The firm's IT lead has been asked to roll out a new legal tool in Claude and wants to know what he controls and what each lawyer will get back. Litera's Claude marketplace listing describes its connector as built for firm governance, in two ways. First, results are limited to what the signed-in user is authorized to see. Second, the firm's tenant administrator, the person who manages the firm's Litera tenant, decides who can use the connector and which capabilities are enabled. If he holds that role, he chooses the users and the capabilities, such as document comparison or the Foundation tools. Enabling the connector and granting entitlements is also one of the listed requirements for anyone to use it.